**Q: Which Zoom events does the Zoom plugin's Team Chat chatbot example handle, and does it reject ones it doesn't know?**

It handles five, and it does not reject the rest. The webhook handler in the Zoom plugin's Team Chat chatbot example (anthropics/knowledge-work-plugins) has a case for each of these events:

- `endpoint.url_validation` is Zoom's check of the endpoint URL.
- `bot_installed` logs `payload.accountId`.
- `bot_notification` arrives for a slash command or a direct message.
- `interactive_message_actions` arrives for a button click.
- `app_deauthorized` means the bot was uninstalled, and it also logs `payload.accountId`.

Any other event falls to the default case, which logs it and still answers with HTTP 200:

```javascript
default:
  console.log('Unsupported event:', event);
  return res.status(200).json({ success: true });
```